A question about a long equipment manual may depend on a few paragraphs out of many pages. Current Claude models (Claude 4.6 and later, and Claude Haiku 4.5) are helped to concentrate on those paragraphs, and to disregard everything else, when the prompt requests the supporting passages first:

```text
Find quotes from the manual that are relevant to the question. Place these in <quotes> tags. Then, based on these quotes, give your answer in <info> tags.
```

Asking for quotes ahead of the answer is called grounding responses in quotes.